**Q: Am I right that Anthropic wants pen testing built into the delivery pipeline and aimed at staging?**

That's correct. In "Preparing your security program for AI-accelerated offense," Anthropic recommends adding automated penetration testing to your continuous delivery pipeline. The benefit it gives is that you can run the same scanning for staging that attackers will run against your production systems. This is one of the measures under the article's third recommendation, "Find bugs before you ship them," which tells organizations to assume that bugs reaching production will eventually be found and to test well before then.